**Finding out why Claude declined an API request**

A developer who wants to know why Claude declined a request made through the Claude API can find the reason on the response itself. Two pieces of information come back with a refusal: a category that identifies the kind of refusal, and an explanation written so that a person can read it. According to Anthropic's changelog entry "Refusal responses now say why", both are delivered in one place, the response field named `stop_details`.